Having read every line of the runner and the scorer for his math-homework helper, a developer finds no bugs. Yet the tests cannot tell apart the two configurations that he is trying on the Claude API, and some "wrong" answers look fine to him.

The part left unexamined is task design, one area of an eval health audit on Claude Platform projects. Task design checks concern the test cases themselves, and they ask three things:

- What is being asked in each case?
- What counts as correct?
- Can the set as a whole distinguish between the systems being compared?

The first two apply case by case. For instance, would two independent domain experts, shown the same output, agree on pass versus fail? The third applies to the collection. He turns from the code to the case file and puts these questions to his homework problems.